**When the JSON is the answer, not a tool's input**

A developer wants every reply from Claude Opus 5.5 to arrive as JSON with a set layout, and considers forcing a tool call to get it. That plan fails, since Claude Opus 5.5 returns a 400 error when `tool_choice` has type `tool` or `any`. The developer's real need is a response in a fixed JSON shape. On the Claude API, the approach that fits is to leave `tool_choice` set to `auto` and use structured outputs.